Pairing a Claude Fable 5.2 executor with Claude Fable 5.1 as its advisor returned a 400 error under the rule published November 9, 2026, and so did any other advisor outside the two new models. An executor on Claude Mythos 5.2 faced the identical restriction. Either executor accepted only Claude Fable 5.2 or Claude Mythos 5.2 in the advisor role of the advisor tool.